Staff at a toy manufacturer use Claude in many places, and the internal-tools developer has been asked for an inventory: which ones stop working off the company network once access is restricted by address?

A Claude Enterprise organization's IP allowlist (beta) cuts off users outside the listed ranges in Claude in a browser, the desktop apps, the mobile apps, Claude in Chrome, the Office add-ins, Cowork, and Remote Tools. Claude Code is included when users sign in with their Claude account. Connectors and artifacts in these apps are covered too.

The other column of her inventory has four entries that the allowlist doesn't cover: Claude Design, Claude in Slack, Claude Academy, and artifacts that a user shared outside the organization. A product designer working from home is therefore blocked in the desktop app, while Claude Design is not restricted by the list.